The cache-preserving escape hatches in Claude API prompt caching are alternative ways to make three changes that normally invalidate the cache: editing tool definitions, editing system prompt content, and changing `effort`. Each one moves the change out of the top-level request and into a system message inside `messages[]`, placed after the cached prefix. Prompt caching is a prefix match, so the earlier bytes stay identical and remain reusable. The hatches are not enabled as a group: every one has its own list of supported models and its own beta-header rule.